**`xhigh` and `max` effort with thinking off**

The effort levels `xhigh` and `max`, set through `output_config.effort` in the Claude API, are unavailable on some Claude models while thinking is off. Thinking counts as off when its type is `"disabled"` or `"between_tools"`. On a model with this limit, the combination returns a 400 `invalid_request_error` like this one:

```text
output_config.effort 'xhigh' is not supported when thinking is disabled on this model. Use effort 'high' or below, or enable thinking.
```